**New to this. How long does a self-hosted Claude Managed Agents server wait on an MCP tool, and where do I change that on Docker Compose?**

It waits 4 minutes. The setting is `limits.mcp_call_timeout`, which defaults to `4m` and has the environment variable `CMA_LIMITS__MCP_CALL_TIMEOUT`. When one MCP tool call runs past that time, the server gives it up.

For slower tools, raise the value in `compose.config.yaml`, the settings file that sits beside `docker-compose.yml` in the extracted archive. Then run these commands from the directory that holds the file:

```bash
docker compose restart cma-server
docker compose ps cma-server
```

Confirm that the second command shows `healthy`. The restart succeeds even when the server can't start, so the first command alone doesn't prove that the new timeout is in effect.